Basic text extraction needs no extra reading in Anthropic's example PDF Agent Skill, because the Python quick start sits in the main file. It opens a document with `pypdf` and loops over the pages:

```python
from pypdf import PdfReader

reader = PdfReader("document.pdf")
text = ""
for page in reader.pages:
    text += page.extract_text()
```

Filling out a form sends Claude to `./forms.md`, whereas a need for JavaScript libraries, advanced features or detailed examples sends it to `./reference.md`. The file that holds the quick start and both pointers is `pdf/SKILL.md`.